Shortening review retention in an Enterprise Frontier Safeguards (EFS) Amazon S3 bucket for Claude affects files already stored: older ones can expire and earlier versions can disappear. Every object whose name starts with `review-` expires whether or not its review is finished, so allow at least 8 days beyond the time to respond to a case, a figure that Anthropic can give you. The Terraform variable is `review_expiry_days`, from 1 to 9999 with a default of 2555 (roughly 7 years), set through `-var "review_expiry_days=<days>"`. Apart from it, don't edit the bucket's configuration or policy, the key's policy, the roles or their policies.